**Q: Hi! Totally new here. Are MCP tunnels generally available yet, and does it matter which Claude product my team is on?**

They are not generally available on Claude Platform. MCP tunnels there are in research preview, and you request access to try them through this form: https://claude.com/form/mcp-tunnels

The product does matter. Claude Enterprise customers have their own steps for three tasks:

- tracking expiry dates
- responding to a compromised tunnel
- removing a tunnel

So confirm which product your tunnel belongs to before copying any procedure. The Claude Platform breach-response and teardown sequences (stopping the stack, archiving the tunnel in the Claude Console, and so on) are meant for Claude Platform tunnels, and a team on Claude Enterprise should use the Enterprise steps for those jobs.